A reporting script sends the same long system prompt to the Claude API once every fifteen minutes and has prompt caching turned on, yet it sees no cache reads. The gap between runs explains it: each follow-up call lands outside the cache lifetime, which is 5 minutes unless you ask for more. The developer can bring the calls closer together so they fall inside that window, or pay extra for the 1-hour cache duration that Anthropic provides as the longer option.